**Q: Does the AI usage policy Claude drafts for a nonprofit say anything about when it gets revisited?**

Yes. In Claude Academy's "Generate an AI policy" use case, where Claude writes a governance policy for a youth mental health nonprofit, the resulting policy comes with an annual review schedule. That gives the organization a standing once-a-year point to go back over the document. The same guidance advises against stopping there, because AI changes quickly. It recommends adding triggers for updates between the yearly reviews, covering new AI tool adoption, policy violations, regulatory changes and sector guidance. Think of the annual schedule as the part already included and the interim triggers as the part you add.